Your handler for computer use or browser use in the Claude Messages API needs a branch for member tools you switched off. Such a member no longer appears among the tools sent to Claude, yet if it is named in a call anyway, the right response is a `tool_result` that reports an error. Members you never listed are unaffected and keep their defaults, exactly as `{}` or a restated default would leave them. Both behaviors come from the `configs` field on the client toolset entry.